Don't let an incoming token decide on its own which algorithm you trust. When verifying an agent's JWT from Claude Managed Agents, look up the issuer's key by `kid`, check the signature with it, and require the token's `alg` to match the key's `alg` (`ES256` at present). HMAC algorithms and `none` are always refused. The token is a workload authorization grant, a beta feature available by request, and its `typ` header must read `oauth-wag+jwt`.